An IT administrator named Devraj has a package of skills that teaches Claude his company's deployment process. The platform team wants it in their channel alone, while a colleague argues that it belongs with the engineering repositories and connectors that several channels already share.

Claude Tag, the second generation of the Claude app in Slack, supports both placements for a plugin, its term for such a package of skills. An Owner or a Claude Tag admin (a custom role permission available on the Enterprise plan) can add the plugin to a bundle, a named set of connectors, repositories, allowed domains, plugins, and instructions for one kind of work. The plugin then goes wherever that bundle applies. Alternatively, the same people can add the plugin directly to all of Slack, to a workspace, or to a channel. For the platform team's request, Devraj attaches it straight to their channel.